**Looking at a Claude Managed Agents transcript, a log dump got cut short and there's a file path after it. Was the rest of the output lost?**

Nothing was lost. Starting May 19, 2026, Claude Managed Agents automatically spilled large tool outputs to a file in the sandbox. The threshold was output exceeding 100k characters, or about 25k tokens, and it applied to both `agent_toolset` tools and MCP tools.

What you saw is what the model received: a truncated preview together with the file path. The model could then read the full content from that file. A 300k-character log dump, for example, would cross the threshold and be handled this way.